**Q: Our members keep asking for higher spend limits and I'd love to handle that from a script. Does the Claude Platform Organization API let me review and decide those requests?**

It does, with four endpoints:

```
GET /v1/organizations/spend_limit_increase_requests
GET /v1/organizations/spend_limit_increase_requests/{spend_limit_increase_request_id}
POST /v1/organizations/spend_limit_increase_requests/{spend_limit_increase_request_id}/approve
POST /v1/organizations/spend_limit_increase_requests/{spend_limit_increase_request_id}/deny
```

The first lists spend limit increase requests, most recent first. The second retrieves a single request by its ID. To decide on a pending request, send a `POST` to that request's path with `/approve` or `/deny` appended: `/approve` approves the pending request and `/deny` denies it.